For real-time prices on oil, gas and other commodities inside Claude, the Claude marketplace on claude.com lists a plugin built around that data. Its listing presents it as an MCP server for energy commodities, and users can add it to Claude from its marketplace page. The plugin's full name is "OilPriceAPI — Oil, Gas & Commodity Prices".